Preparing for emotionally complex conversations, where clarity and empathy are critical, is one reason healthcare and education professionals turn to AI roleplays. Individuals use them too: people recovering from strokes, people with workplace anxiety and people who struggle with stammers have reported being helped. "For these users, the fact that it's a private, safe space with endless practice has been key," said Derek Sessions. He is the CTO of Yoodli, the Claude-based platform these users practiced on, whose reach extends beyond enterprise sales.